**All our Google Cloud AI traffic runs through an internal proxy. Do we have to abandon Vertex AI direct to use Claude in Word and PowerPoint?**

You can keep it. The Claude Office add-ins let a Vertex AI direct connection pass through a gateway or proxy your organization operates. Set the manifest parameter `gcp_base_url` to the gateway's base URL. It must be HTTPS, and it must include the API version:

`https://ai-gateway.example.com/vertex/v1`

Note the `/v1` at the end, which is the API version segment. If Claude Code already reaches Vertex AI through this proxy, copy the value you use for `ANTHROPIC_VERTEX_BASE_URL`, since `gcp_base_url` takes the same one.